Project tracking, chat and source control are the three tool categories covered by the full-featured template in Anthropic's create-cowork-plugin skill. For tracking, the placeholder `~~project tracker` comes with Linear included, while Asana, Jira and Monday are other options. Slack is included for `~~chat`, with Microsoft Teams as the alternative. GitHub is the included server for `~~source control`, and GitLab and Bitbucket are listed as options. A placeholder here represents whichever tool the user connects in its category. The list appears in `CONNECTORS.md` of the `engineering-workflow` example plugin.